**Where to begin when tuning Claude Sonnet 5.6 for cost**

Did the application run without thinking on its previous model? If so, `low` is the first level to try on Claude Sonnet 5.6. Otherwise begin with the default, `medium`. Among the five levels, `max` comes last, because it may use up the `max_tokens` limit before any text appears, or spend many more tokens without improving the answer. The level is set through `output_config.effort`, written `OutputConfig.Effort` in C# and Go and `outputConfig.effort` in Java and PHP.